**The file layout of the Claude for Financial Advisors plugin**

Anthropic's Claude for Financial Advisors plugin gives advisors ready-to-run workflows for Claude Cowork. Its repository, anthropics/claude-for-financial-advisors, consists entirely of Markdown and JSON, and the contributing guide assigns each kind of content a fixed place.

```
skills/<skill-name>/SKILL.md
skills/<skill-name>/templates/
skills/<skill-name>/references/
agents/<name>.md
.mcp.json
partials/
```

A *skill* is a workflow written as plain instructions in `skills/<skill-name>/SKILL.md`. It carries the same frontmatter as the existing skills, with the fields `name` and `description`. The description should stay short, because it is the trigger signal. Material that supports the skill belongs in its `templates/` or `references/` folder.

An *agent* is a single file, `agents/<name>.md`. Every agent has one narrow job and states which connectors it reads from.

A *connector* links the plugin to a third-party system that an advisor's firm already uses. Connectors are declared once, in `.mcp.json`, and described in `README.md`. The guide sets a condition on adding one: a skill must actually read from it.

A *partial* is a passage that several skills share, kept in `partials/`. It is attached at the point where a `SKILL.md` names it, in this form:

```
@${CLAUDE_PLUGIN_ROOT}/partials/<path>
```

A passage common to several skills therefore goes in `partials/`, while a template for one skill goes in the `templates/` folder under that skill's own directory.